**Upgrading runners that boot per session**

Nadia's platform boots a fresh machine whenever a Claude Code cloud session is queued, and keeps a couple of spares waiting. To roll out a new version she is tempted to bounce everything that is currently running. Her machines are on-demand runners in a Claude Code self-hosted environment (public beta on Team and Enterprise plans), launched by her `spawn-runner` hook, and bouncing them is the wrong move.

She reads the changelog entries between her version and the one she's installing, then changes the image that the `spawn-runner` hook starts. Each new runner gets the new version from then on. A runner that's already up keeps its version until it exits, and that includes the standby runners that `--min-idle` started. She doesn't restart any of them, because each runner's work order is single-use.